The scope of `max_uses` is a turn, not a conversation. This integer on the Claude Messages API advisor tool (beta) caps how many times the executor model can consult the advisor model:

```json
{"type": "advisor_20260301", "name": "advisor", "model": "claude-opus-5-6", "max_uses": 3}
```

Calls beyond the cap return an `advisor_tool_result_error` with `error_code: "max_uses_exceeded"`, and the executor proceeds without further advice. One exception applies: a turn resumed with a resumption token (Resumable Messages, beta) is capped per request, so it can total more than `max_uses` calls.